Cowork's biggest untapped potential at Thomson Reuters, according to CTO Joel Hron, is "moving from person-by-person learning to reusable internal capabilities." He told Anthropic that the next step is to systematize what teams have learned through shared plugins, standard workflows for common tasks and a way to distribute "how we work" patterns across the enterprise. Hron likened this to engineering norms such as code review and shared practices.